A general aviation pilot choosing between airfields may want to know what each charges for landing, what fuel costs there, and what other pilots say about transport, facilities and local quirks. Airfield Directory, a plugin in the Claude marketplace, addresses these questions. Aerops supplies the landing fees and fuel prices it compares, and the insider tips appear in pilot reports from the community, according to the listing.